A person who is prompted for information inside a Model Context Protocol (MCP) client must be able to tell which server is asking; showing this clearly is a MUST for the client. That person should also see what is wanted and the reason for it, have approval controls available, and be free to decline at any moment, each of which is a SHOULD. The MCP 2026-07-28 specification lists these as client security considerations for elicitation, its feature for server-initiated requests for user input.